Changing the amount of an automatically raised Claude Enterprise per-user spend limit before its revert cancels the revert permanently, in claude.ai and through the Claude API alike. Restoring the raised amount afterward does not bring that raise back, although an automatic approval in a later period can begin a new one on that limit. Writing the identical amount has a different result: the raise survives and the limit reverts anyway. The ended raise is visible in the beta List Spend Limits response (`GET /v1/organizations/spend_limits`), where the read-only `auto_raise` field turns to `null`.